The Claude Code ROI guide in Anthropic's claude-code-monitoring-guide repository asks how developer tenure correlates with effective Claude Code usage. Its pseudocode assumes that tenure data is already available in the organization's analytics platform. It correlates tool acceptance rates (each developer's share of accepted code edit decisions) with the experience categories junior, mid and senior, then tracks those rates over a 90-day window grouped by experience level.

```
correlate(developerExperienceCategory, acceptanceRates)

// Track progression over onboarding timeline
timeSeriesAnalysis(acceptanceRates, timeWindow=90d, groupBy=experienceLevel)
```